Defining tools, resources and prompts with MCP, using the server inspector and implementing an MCP client are skills taught in Claude Academy's course "Claude on Google Cloud". Learners also get a lesson on MCP clients, one on accessing resources and one on prompts in the client. The module holding these lessons spells out the abbreviation in its title, "Model Context Protocol".